**Runbook: checking preserved-thinking errors on Google Cloud Vertex AI or Amazon Bedrock**

Use this runbook when a service calls Claude Fable 5.1, Claude Opus 5.5, Claude Sonnet 5.5 or Claude Haiku 5.5 on Vertex AI or Bedrock without setting `prefix_mismatch_behavior`, and you need to learn whether edited histories get a 400. The error comes from preserved thinking, the check that a replayed `thinking` block matches the conversation that produced it.

1. **Find the first-use date.** An account or project that first used Claude on that platform on or after August 31, 2026 gets the 400. For one that started earlier, the error might or might not occur.
2. **Look up how the platform takes betas.** The name `thinking-binding-controls-2026-08-01` is the same on every platform that offers it, but the Claude API, Claude Platform on AWS, Bedrock, Vertex AI and Microsoft Foundry accept betas differently. Confirm availability and mechanics in the platform's documentation.
3. **Build the test history.** Have the model your code targets produce a conversation, then edit it at a point that a thinking block follows.
4. **Send two requests** with the beta and without the field, one edited and one unedited. Use the account's own client and read `input_transformations` from the responses, since the script `drop_block_probe.py` is first-party only and cannot replay Bedrock or Vertex AI captures.
5. **Compare.** A 400 on the edited request alone is the check's error. A 400 on both cannot be attributed to it, and an empty array settles nothing.

Two cautions apply. If part of the workload goes through the Message Batches API, its 200 arrives whether or not the request got the check's error, so it shows neither a pass nor a lack of enforcement. Proving the enforced path is work for a test key and never for production traffic.